"It's just slow" is the entire bug report on a museum audio-guide script generator that calls the Claude API. The developer's instinct is to start swapping settings, but she has no eval (a test showing that answer quality holds) and assumes nothing useful can happen until one exists.

The first step needs no eval and no spending. Latency work on a Claude API application begins with a profile: reading the code that makes the calls and any timing logs, to learn what people actually wait for and where the time goes. Running `/claude-api latency-optimize` with nothing after it does this reading first and reports two or three changes that fit.

The profile, the list of options and proposed diffs can all be produced without an eval. What cannot be produced without one is a verdict that any change is a win.